# `service_tier` in a Message Batch request

`service_tier` is an optional parameter in the `params` of a Claude Message Batch request. It determines whether the request uses priority capacity (if available) or standard capacity, reflecting the different levels of service that Anthropic offers for API requests. The two accepted values are `"auto"` and `"standard_only"`.

```json
"service_tier": "standard_only"
```